**Q: We have hours of Gong calls from our best reps, plus a busy Slack brand channel. Surely those show how we really talk, so Brand Voice treats them as rules to follow?**

They count, but not as rules. The discover-brand skill in Tribe AI's Brand Voice plugin files them as CONVERSATIONAL, meaning implicit brand voice drawn from actual communications. The category covers sales call transcripts (especially successful ones), meeting notes with customer-facing language, internal discussions about positioning, and Slack threads on brand decisions. Its trust weight is 0.6, on a scale where official brand documentation is 1.0, because this material is "valuable for patterns, not prescriptive". Your top performers' calls reveal recurring language without dictating it.